**Q: Our dead-letter queue replayed a failed unlink three days late. It returned 200 with `revoked_connection_ids: []`. Can I close the ticket?**

Keep it open. If the original call to the Claude API's `POST /v1/user_profiles/{id}/unlink` returned `503`, it might have ended only some of the connections. More than a day later, a repeat can return `200` with an empty list, and that proves nothing about the cleanup. The late repeat doesn't revoke what's left of the connections that the failed request ended, so they can keep OAuth tokens or billing access.

To finish, send a revocation request to `auth.claude.com` for each `connection_id` that you had stored before the failed call, which works at any time. This applies to Linked billing in Claude Platform OAuth, a Beta Service that can change and might not suit production use.